# Design note: storing chat records from the Compliance API

This note covers a table with one row per chat, filled from the Compliance API's Get chat messages endpoint, `GET /v1/compliance/apps/chats/{claude_chat_id}/messages`. Four chat-level fields shape the design.

**Organization key.** Two fields identify the organization that owns the chat. `organization_id`, with values like `org_abc123`, is deprecated. The table keys on `organization_uuid`, which holds the organization's UUID, for example `abcdef01-2345-6789-abcd-ef0123456789`.

**Creator columns.** The `user` object supplies `id` and `email_address` for the person who created the chat. Both columns must allow null, because the whole object is null when the API key is restricted to a single organization and the creator has stopped being a member of it.

**Tags.** The `tags` field maps the text of each tag key to the text of its value. It covers tags set on the chat itself and leaves out a project's tags. An empty map arrives when the chat has no tags, when `deleted_at` is set, while the chat is in a project, or when the tags aren't served. The table stores an empty map as "no tags returned", since it doesn't always mean that the chat has none.

**Change detection.** The chat's `updated_at` moves on three events: a new message arrives, the chat is moved into or out of a project, or it is deleted in claude.ai. Other edits, renaming among them, are not guaranteed to change it. A job that rewrites a row only when `updated_at` has advanced can keep an outdated `name`, so the job compares `name` directly on each fetch.